**API scope of server-side fallback**

Server-side fallback works on exactly one API: the Claude Messages API. There, in beta and with `server-side-fallback-2026-07-01` sent on the request, a refusal can be rerun on another model in the same call. Managed Agents doesn't have this feature. A developer using Managed Agents deals with the refused turn in a different way, following Claude Platform's guidance on Refusals and fallback.